Claude Code's OpenTelemetry export consists of the raw event stream only, as far as security auditing goes. Events such as `tool_decision` and `auth` report what happened, and the analysis is left to the receiving system. An organization sets up anomaly detection, baselining, correlation across sessions, and alerting in its Security Information and Event Management (SIEM) platform or its observability backend.